A company's live ledger, transactions, contracts and accounting policies are the basis for each answer an agent gives and each action it takes, with control staying in human hands. That is the claim made in the Claude Marketplace listing for Rillet, an agentic ERP. The arrangement rests on Claude connecting directly to Rillet, which supplies AI agents with the context and tools they need for reasoning, for running accounting workflows of several steps and for acting.